**Q: Our Claude Cowork pilot went well and now everyone wants in. What does Anthropic say the next few months should look like?**

Months 4-6 are the Scale phase in Anthropic's guide "Deploying Claude across your organization." It lists three actions: set up an admin-provisioned plugin marketplace, encode what the pilot learned as org-wide skills, and onboard the next wave of users. The target is for the department to reach Level 4, the adoption level at which a curated, maintained bundle of skills, subagents and connectors defines how the department works with Claude. Expected signs of progress are skills shared across teams, new hires ramping on encoded workflows, and a decline in "how do I" support tickets.